# Worked example: pricing a day of web search on the Claude API

A research assistant built on the Claude API uses the web search tool, which lets Claude look up current web content. In one day it runs 3,000 successful searches through regular Messages API requests and 2,000 successful searches through the Message Batches API. Another 100 searches fail with an error.

**Step 1: count billable searches.** A search is one use whether it brings back one result or many, so result counts play no part. The 100 failed searches are not billed. That leaves 3,000 + 2,000 = 5,000.

**Step 2: apply the rate.** The Claude API charges $10 USD per 1,000 searches. Web search calls in batches have the same price as those in regular Messages API requests, so a single rate covers both groups: 5,000 ÷ 1,000 × $10 = $50.

**Step 3: add tokens.** The $50 sits on top of standard token costs for search-generated content. Results are counted as input tokens when Claude searches again within the same turn, and also in later turns of the conversation. A user who asks three follow-up questions that trigger no new search adds no search fees, yet the earlier results still count as input in those turns.

**Where the numbers come from.** Each response reports its searches next to its tokens:

```json
{
  "usage": {
    "input_tokens": 105,
    "output_tokens": 6039,
    "cache_read_input_tokens": 7123,
    "cache_creation_input_tokens": 7345,
    "server_tool_use": {
      "web_search_requests": 1
    }
  }
}
```

This response made one search, shown in `usage.server_tool_use.web_search_requests`, which costs $0.01. The four token fields feed the token side of the bill.